# Code review: a bootstrap configuration file for Claude Desktop

Claude Desktop reads JSON for local-file or bootstrap remote configuration, and MDM key names for plist or registry deployment. This draft mixed the two.

```json
{
  "artifacts": {
    "artifactsDeviceAccessEnabled": false,
    "artifactsEmbeddedVideosEnabled": true
  },
  "mcp": { "mcpAppWidgetsEnabled": true },
  "managedProjects": [{ "name": "Handbook" }]
}
```

**Artifact keys.** Those are the MDM names of two booleans from v20.3155.1 (2026-12-24), one allowing artifacts to use devices and one allowing embedded videos. In JSON they drop the prefix.

**Interactive content.** `mcpAppWidgetsEnabled` is written `mcp.appWidgetsEnabled`.

**Managed projects.** The array belongs under `workspace`, and its objects have four string fields: `id`, `name`, `description` and `instructions`.

The revision uses all seven keys that v20.10192.0 (2026-12-29) added:

```json
{
  "artifacts": {
    "deviceAccessEnabled": false,
    "embeddedVideosEnabled": true
  },
  "otlp": { "rateChatsEnabled": true },
  "models": { "deniedModels": ["<string>"] },
  "mcp": { "appWidgetsEnabled": true },
  "workspace": {
    "incognitoChatsEnabled": true,
    "locationMetadataEnabled": false,
    "managedProjects": [
      {
        "id": "handbook",
        "name": "Handbook",
        "description": "Staff handbook drafts",
        "instructions": "Use the house style."
      }
    ]
  },
  "builtinBrowser": { "signInCodesEnabled": false }
}
```

Of those seven, `rateChatsEnabled`, `deniedModels`, `incognitoChatsEnabled`, `locationMetadataEnabled` and `managedProjects` keep the same name in MDM. One-time sign-in codes use `builtinBrowserSignInCodesEnabled` there.

The author also asked whether numeric values in `otlpResourceAttributes` need quotes. From v20.10192.0 they do not: that release accepted numbers, `true` and `false` unquoted.